Tracking down how often an application was receiving 429 errors from the Claude API, and how its usage looked in a given hour or minute, got a home in the Claude Console on May 22, 2025. Both the 429 error rates and the hour and minute granularity were added that day to the Console's Usage page.